**Lab exercise: writing beta names in raw HTTP and on the command line**

Betas are experimental Claude API features that a request enables by name. The names `feature1`, `feature2` and `feature3` below are placeholders.

*Step 1. Enable one beta on a Messages request.* Add a single line to the usual headers, substituting the exact name that the feature's documentation states.

```http
POST /v1/messages
Authorization: Bearer YOUR_API_KEY
anthropic-version: 2026-10-21
anthropic-beta: BETA_FEATURE_NAME
content-type: application/json
```

*Step 2. Extend the request to three betas in two ways.* One header can hold all the names, separated by commas:

```http
anthropic-beta: feature1,feature2,feature3
```

The header can also appear three times:

```http
anthropic-beta: feature1
anthropic-beta: feature2
anthropic-beta: feature3
```

Both versions have the same effect on the Claude API, which reads every `anthropic-beta` header it receives.

*Step 3. Express two betas with the Claude Platform CLI.* The `--beta` flag offers a matching pair of styles. Write `--beta feature1,feature2` to use one flag, or `--beta feature1 --beta feature2` to repeat it.

*Step 4. Decide which header form from step 2 suits other platforms.* Choose the comma-separated one. On Claude Platform on AWS, Claude Models on Google Cloud (Anthropic managed or Google managed) and Claude in Microsoft Foundry, several betas belong in one header.

*Check question.* What happens when the three-line form reaches Claude Models on Google Cloud (Google managed)?

*Answer.* That platform reads only one `anthropic-beta` header and ignores the other two, so the betas named in those two headers don't take effect.